Claude Desktop v1.49585.0 (2026-09-08) removed the Git requirement for local Code sessions that don't use a worktree. On Windows, this meant Git for Windows (Git Bash) was no longer needed to start a session. The removal was stated only for local sessions without a worktree, so it does not extend to sessions that use one.